**Changing RBAC group membership from Rust**

Taking a user out of a role-based access control (RBAC) group uses `DELETE /v1/organizations/rbac_groups/{rbac_group_id}/members/{user_id}`; in anthropic-sdk-rust, Anthropic's Rust SDK, that is `remove(MemberRemoveParams)`, with `BetaDeletedRbacGroupMember` as the result. Putting a member in uses a `POST` to `/v1/organizations/rbac_groups/{rbac_group_id}/members`, which is `add(MemberAddParams)` and yields `BetaRbacGroupMember`. A `GET` on that members path is `list(MemberListParams)` and yields `Page<BetaRbacGroupMember>`. The methods are grouped on the beta resource `client.beta().organization().rbac_groups().members()`.

```rust
// l: MemberListParams, r: MemberRemoveParams
let members = client.beta().organization().rbac_groups().members().list(l).await;
let removed = client.beta().organization().rbac_groups().members().remove(r).await;
```